**I should call `login()` after initializing each Zoom Contact Center iOS service, correct?**

Not according to the iOS Service Patterns in the Zoom plugin from Anthropic's knowledge-work-plugins repository. Only the chat pattern calls `login()`. It does so immediately after `chat.initialize(with: item)`, inside the check for the `.initial` status:

```swift
if chat.status == .initial {
    chat.initialize(with: item)
    chat.login()
}
```

The video and scheduled callback patterns initialize without any `login()` call. The scheduled callback block, for instance, contains just the initialization:

```swift
if scheduled.status == .initial {
    scheduled.initialize(with: item)
}
```

The video block has the same shape, with `video.initialize(with: item)` as its only statement.